Remote workers type a region into a coworking-space finder, and its agent sometimes fans out over dozens of venue sites in a parallel batch. The founder allows $5 per search and asks whether a limit would cover those batches too. The developer's draft config says `"amount": "5"`.

A session in Claude Managed Agents (beta) accepts a `budget`, and this spending cap includes workflow runs, the mechanism for work with many pieces. The draft has the unit wrong, however. The `amount` string is in cents, so "500" means $5 and "2500" means $25.00, while "5" would be five cents. The corrected Python SDK call, for an existing `agent` and environment `env`:

```python
session = client.beta.sessions.create(
    agent=agent.id,
    environment_id=env.id,
    async_tools={"type": "enabled"},
    budget={"type": "limit", "max_list_cost": {"amount": "500", "currency": "USD"}},  # $5
)
```

The cap is passed at session creation, with `amount` written as a string inside `max_list_cost`.